Operator authority is what an application needs when it flips a mode or injects state in the middle of a Claude API conversation. An instruction such as "Terse mode enabled - keep responses under 40 words." comes from the operator of the product, and the Messages API has a way to send it as such. The application places the text in `messages` under the role `system`, which makes it a mid-conversation system message. This works only on models that support the feature; on any other model the request fails with HTTP 400.